Some evals (evaluations) look rigorous, while others actually help teams adopt new models with confidence. What sets the second kind apart from the first was one topic of a Code with Claude session about evaluating Replit Agent, given by Replit's Michele Catasta. The speaker who joined him to address that difference was Anthropic's Hannah Moran.